**Reading second-factor status on a magic link sign-in**

A null second-factor value on a successful magic link sign-in does not say that no second factor was used; it says this event did not record the status. An external identity provider may have handled authentication where Anthropic cannot see the factor, or a multistep login may report its MFA (multi-factor authentication) on a different activity. The non-null values are "not_used" and "unspecified", and records older than the field may omit it. In the Compliance API feed (GET `/v1/compliance/activities`), this is `mfa_method` on `magic_link_login_succeeded` activities.